**Our new hire runs the same script I do against Claude in Microsoft Foundry. Mine works; hers fails with `403 Forbidden`. Should she refresh her token?**

Check her permissions first. An expired Microsoft Entra ID token is something to look for with `401 Unauthorized`, whereas `403 Forbidden` from Claude in Microsoft Foundry can mean that the Azure account lacks the permissions it needs. Access is governed by Azure role-based access control (RBAC), so make sure her account has a suitable role assigned for the Foundry resource. **Foundry User** and **Cognitive Services User** are two examples of roles that fit. Missing permissions are a likely cause rather than a certain one.